# Code review: a Claude re-ranker that returns full text

**Context.** The pull request adds re-ranking, in which Claude reorders the merged results of a vector and BM25 hybrid search. The submitted Python:

```python
def reranker_fn(docs, query_text, k):
    joined_docs = "\n".join([doc["content"] for doc in docs])
    instruction = f"Return the complete text of the {k} most relevant documents."
```

**Comment 1: ask for IDs, not text.** Requesting the complete text of each relevant document means waiting while Claude copies large amounts of text. Give every chunk a unique ID ahead of time and have Claude return only the IDs in its preferred order. This makes re-ranking much faster and yields the same reordering.

**Comment 2: the IDs must appear in the prompt.** The pattern from the Claude Academy course on Claude with Google Cloud's Vertex AI wraps each document like this:

```python
joined_docs = "\n".join([
    f"""
<document>
<document_id>{doc["id"]}</document_id>
<document_content>{doc["content"]}</document_content>
</document>
"""
    for doc in docs
])
```

**Comment 3: the prompt is incomplete.** `query_text` is never used. A re-ranking prompt gives Claude the user's question and all the candidate documents with their ids, then asks for the `k` most relevant ones in order of decreasing relevance.

**Comment 4: specify the reply format.** End the prompt with the JSON shape:

```text
{
"document_ids": str[] # List document ids, {k} elements long, sorted in order of decreasing relevance
}
```

**Requested changes.** After joining the documents, the function should build the prompt from the question and documents, send it to Claude with the JSON response format, and parse and return the reordered document IDs.